The `auto` example in the Claude Cookbook "Tool choice" notebook gave Claude Haiku 5.5 a mock `web_search` tool, set `tool_choice={"type": "auto"}` so that the model could choose whether to call it, and used a system prompt limiting searches to queries it could not confidently answer. Asked "What color is the sky?" and "Who won the superbowl in 2022?", Claude replied directly with no tool call. Asked "Who won the most recent Miami Grand Prix?", it called `web_search`, because it could not be sure that its knowledge was current.